**How Claude Code finds project instructions when CLAUDE.md is absent**

Many projects keep a file of written instructions for the coding tools that work in them. Two names for such a file matter to Claude Code users: CLAUDE.md and AGENTS.md. Anthropic's changelog entry "Claude Code now reads AGENTS.md when a project has no CLAUDE.md" describes a fallback between them. If Claude Code finds no CLAUDE.md in a project, it reads AGENTS.md in its place. A project whose instructions already live in AGENTS.md therefore works without being changed.

The fallback depends on one condition, which is the absence of CLAUDE.md. When that condition holds and AGENTS.md is present, the terminal reports what happened before the session continues with a normal turn:

```
no CLAUDE.md found; AGENTS.md loaded
```

The first half of that line states the condition, and the second half states the result.

Anthropic gives two practical consequences. The first concerns teams that use several coding tools and maintain a single instructions file for all of them: such a team doesn't need to make a second copy for Claude Code. The second concerns first use: according to Anthropic, a person opening the project for the first time has nothing to set up.

The fallback needs a recent release. The minimum is Claude Code 2.1.277, and some setups, such as Amazon Bedrock or a configuration with telemetry off, need 2.1.281 or later.